`sandbox.idleTimeout` belongs in every sandbox values file, with the value `30m`, if your agents leave processes running and you're upgrading self-hosted Claude Managed Agents on Kubernetes from 0.15.0 or earlier. That value was the old default. Without it, releases after 0.15.0 end an idle sandbox after about 5 minutes, and the processes inside the sandbox end with it.